`client.organization.workspaces.rate_limits` handles a workspace's rate limits in the Anthropic Python SDK. `list(workspace_id, **params)` sends GET /v1/organizations/workspaces/{workspace_id}/rate_limits and returns `SyncPageCursor[WorkspaceRateLimit]`. `update(rate_limit_id, *, workspace_id, **params)` sends POST /v1/organizations/workspaces/{workspace_id}/rate_limits/{rate_limit_id} and returns a `WorkspaceRateLimit`; in this method `workspace_id` is keyword-only. Below, `client` is the SDK client and `params` holds keyword parameters.

```python
page = client.organization.workspaces.rate_limits.list(workspace_id)
limit = client.organization.workspaces.rate_limits.update(
    rate_limit_id, workspace_id=workspace_id, **params
)
```